Marcus leads application security at an insurance company and presents to the leadership team on Monday. He needs to know what is most serious, what has stalled, which teams carry the most exposure, and whether things are getting better.

Mend AppSec MCP, a Claude marketplace listing that connects Claude to Mend.io platform data, covers each of those questions. Its listing says security teams can ask Claude to summarize critical findings. They can have it identify remediation work that is overdue or blocked, compare risk across applications or teams, and surface trends. They can also ask it to generate executive-ready security updates from their data.

Marcus can ask Claude for these in turn, starting with the critical findings and ending with a request for an update written for executives, each drawn from his company's Mend.io data.